A supervising partner has twenty minutes to review a regulatory digest with thirty citations, and she needs to know which to check first.

The `reg-feed-watcher` skill (regulatory-legal plugin, anthropics/claude-for-legal) tells Claude to tag every citation and regulatory item by origin:

- `[Federal Register]`, `[<regulator> RSS]`, `[CourtListener]`, or the specific MCP tool name for items retrieved via connector
- `[web search — verify]` for web search items
- `[model knowledge — verify]` for items from the model's training data
- `[user provided]` for manually pasted items

According to the skill, items tagged `verify` carry higher fabrication risk than tool-retrieved items and should be checked first, so she starts there. The tags must never be stripped or collapsed, because they are the user's fastest signal about which citations to verify.